**Q: I'd like the Claude API to give up on a request after exactly 5 minutes. Can `server_timeout_minutes` do that?**

No. The beta `server_timeout_minutes` parameter accepts integers from 15 to 60 and defaults to 60, so 15 is the lowest setting. It is also an upper bound on how long the server works on the request, not a precise cutoff.

```json
{"server_timeout_minutes": 15}
```

A request still running at the timeout ends in a `timeout_error`. If you also send `"resumption": {"type": "enabled"}`, it ends with `stop_reason: "server_timeout"` instead, except when it has no new output or the server cannot stop it cleanly. A client that enables `resumption` can set its own timeout to the same value.